A debugging script that dumps a sandbox's environment variables into a log would record a credential able to post a session's events and to read or change its attached memory stores. In self-hosted Claude Managed Agents, logs are one of three forbidden places for that value, alongside images and shared volumes. Its only proper destination is the sandbox handling the session it was issued for. Anthropic supplies it as the `secret` on the claimed work item, known by the variable name `ANTHROPIC_WORK_SECRET`.